"Can't I just open a session and fill in the details there?" asks a developer adding a tournament-pairing assistant to a chess federation's website. He has an environment ID and nothing else.

In Claude Managed Agents, a session needs an agent that already exists. The agent is the stored object that carries `model`, `system` and `tools`, so `client.beta.agents.create()` is the required first step in the TypeScript SDK. With the returned `agent` in hand, he can point a session at it in either of two ways:

```typescript
// Short form
await client.beta.sessions.create({
  agent: agent.id,
  environment_id: environment.id,
  async_tools: { type: "enabled" },
});

// Object form
await client.beta.sessions.create({
  agent: { type: "agent", id: agent.id, version: agent.version },
  environment_id: environment.id,
  async_tools: { type: "enabled" },
});
```

The short form passes only the ID. The object form also names the agent's version.